**Design note: context management for two chat agents built on the Claude API**

Two conversational agents need different context-management choices. The features under discussion are the memory tool, which gives an agent persistent storage across sessions, and compaction, which replaces earlier conversation with a summary.

**Agent A: a writing assistant with long conversations.** It should remember how each user likes drafts formatted, and its context is almost entirely dialogue.

- *Memory tool: try first.* Learning user preferences across sessions is a workload where memory is the natural starting point. Two items need attention: the policy on PII and sensitive data, and preferences that become stale when a user changes their mind.
- *Compaction: try first for in-session growth.* With dialogue as the primary context, compaction is the leading candidate. Testing should confirm that specific figures, such as a word count the user requested early on, are not summarized away.

**Agent B: a quick-answer chatbot.** Every conversation should be independent, and each one is short.

- *Memory tool: skip.* Sessions are meant to start fresh, and memory would carry cross-session state that the product does not want.
- *Compaction: skip.* Sessions stay well under the context window, so there is no need for headroom. Compaction is lossy, and enabling it here would give up detail for no benefit.

**Outcome.** Agent A starts with both features and is tested for stale preferences and lost numbers. Agent B starts with neither. If its sessions later grow toward the window limit, the compaction decision should be reopened.